When a developer defines a tool such as `create_calendar_event` on the Claude API, Claude asks for it and the developer's code runs it. The exchange therefore has a request travelling from Claude to the application and an answer travelling back. Claude's request is the `tool_use` block; the application's answer is the `tool_result` block. This Python fragment, where `run_tool` is the application's own function, shows both:

```python
if block.type == "tool_use":                     # emitted by Claude
    result = run_tool(block.name, block.input)   # executed by your code
    reply = {
        "type": "tool_result",                   # sent back to Claude
        "tool_use_id": block.id,
        "content": json.dumps(result),
    }
```